**Setting up single sign-on for self-hosted Claude Managed Agents**

Single sign-on setup for a self-hosted Claude Managed Agents server has three steps:

1. Register the server in your OpenID Connect identity provider as an API, using an identifier such as `api://cma-server`, and have clients request tokens for it.
2. Add an entry for the provider under `auth.issuers` in the server's settings file.
3. Restart your servers, then check that sign-in works.